**Expansion skills and reference skills in `employment-legal`**

The `employment-legal` plugin, in Anthropic's anthropics/claude-for-legal repository, has two skills for international expansion:

```
/employment-legal:expansion-kickoff [country]
/employment-legal:expansion-update [country]
```

The kickoff skill starts expansion planning for a new country, and the update skill updates an in-progress expansion tracker. Two reference skills, `internal-investigation` and `international-expansion`, carry the detailed frameworks and templates, which the per-mode skills load as needed.